"How many weeks should I book for prompt rewrites?" asks the lead of a small team whose Claude API app drafts replies to hotel reviews. She has an eval for reply quality and wants a lower bill, and her draft plan lists ten rounds of editing.

An eval-driven cost-reduction search, which lowers cost at equal-or-better quality, typically gets its prompt-editing wins in rounds 1-2. A round means editing the prompt and measuring the variant on the eval. She should put her strongest ideas first. The best candidates are instructions that trigger redundant actions, such as "verify twice" or "be maximally thorough", because cost follows the extra actions triggered, while inert prompt text is nearly free when cached. Her plan can shrink to about 3-4 rounds per model. The early-wins pattern describes what to expect, and her own eval still decides whether each edit helped.